A general counsel has inherited a regulatory monitoring setup from a colleague who left. Before changing anything, she wants to see what was configured and where.

Running `/regulatory-legal:customize`, from the regulatory-legal plugin in Anthropic's claude-for-legal repository, gives her that view. Once the config is read, the skill has Claude show a map of the profile, grouped into sections, with a one-line summary of each current value. There are nine groups:

1. Company / who you are
2. Regulators we watch
3. Policy library
4. Materiality threshold
5. Gap response process
6. Feed configuration
7. People
8. Workflow
9. Integrations

Claude is then to ask, "What would you like to adjust? Pick a section, or describe the change in your own words." She can read the summaries first and choose from there.